**DNS authentication for the MCP Registry**

DNS authentication is a domain-based method for the official Model Context Protocol (MCP) Registry, currently in preview. It relies on a DNS TXT record derived from a public/private key pair:

```text
example.com. IN TXT "v=MCPv1; k=ed25519; p=${PUBLIC_KEY}"
```

An ECDSA P-384 key uses `k=ecdsap384` instead. The record must sit on the domain apex, such as `example.com`, following SPF-style placement. Under a DKIM-style selector like `_mcp-auth.example.com` or `_mcp-registry.example.com`, the registry will not see it, and authentication fails with a generic signature error.